**Q: In Anthropic's find-and-fix loop, I don't need to rebuild the threat model and sandbox before every scan, right?**

Correct. Anthropic's guide "Using LLMs to secure source code" (May 27, 2026) splits its six steps into setup and repetition. The threat model, which defines what counts as a vulnerability, and the sandbox, which isolates agents and proves exploits, are the setup. They are typically done once per codebase. The other four steps, discovery, verification, triage and patching, make up the loop you run again and again against the source code. One condition applies to the setup work: you revisit the threat model and the sandbox when the underlying system changes.